Kiosks in a chain of cinemas talk to a showtime assistant, and the developer has begun sketching a small proxy that counts open sockets so that the backend never holds too many.

A self-hosted Claude Managed Agents server can enforce that cap itself. It listens on `server.addr` (`CMA_SERVER__ADDR`), `127.0.0.1:8400` by default. `server.max_connections` (`CMA_SERVER__MAX_CONNECTIONS`) limits how many connections are open there at once, and its default of `0` means no limit.

```yaml
server:
  addr: 0.0.0.0:8400
  max_connections: 500
```

The number should leave room for more than kiosk requests, since event streams, worker polls, and health probes all count toward it. Once the limit is reached, a new connection waits until another one closes or its client gives up. On Kubernetes that wait can hit the probes, and the kubelet restarts a pod whose probes wait too long.